**Q: When I return my function's output to Claude through the Claude API, which field holds it, and in what form? My tool looks up the time.**

Put it in the `content` property of the tool result block, the block that reports back on a tool call. That property holds the output from running your tool, serialized as a string. For a tool that looks up the time, the value could be `"12:47:13"`. In Python the block looks like this:

```python
{
    "type": "tool_result",
    "tool_use_id": tool_use.id,
    "content": "12:47:13",
    "is_error": False
}
```

If your function returns something other than a string, serialize it to a string first. In the code, `tool_use` is the tool use block in which Claude requested the call.